**Existing MCP connector code and the tunnel header rule**

Python code that already calls a remote Model Context Protocol (MCP) server through the Messages API's MCP connector may be pointed at a server behind an MCP tunnel (research preview on Claude Platform) by changing the `url`. If that code sends the 2025-dated beta, the required-header rule is already met, because `mcp-client-2025-11-20` is accepted alongside `mcp-client-2026-11-21` and `mcp-client-2026-09-15`. The relevant arguments to `client.beta.messages.create`:

```python
mcp_servers=[
    {
        "type": "url",
        "url": "https://echo.YOUR_TUNNEL_DOMAIN_HERE/mcp",
        "name": "echo",
    }
],
tools=[{"type": "mcp_toolset", "mcp_server_name": "echo"}],
betas=["mcp-client-2025-11-20"],
```